**Connected and Connection failed: CMEK check results on Claude Platform**

**Connected** and **Connection failed** are the two outcomes of verifying a customer-managed encryption key (CMEK) in the Claude Console. After adding an Azure Key Vault key on Claude Platform, find it in the **Encryption keys** list and click **Verify** beside it. **Connected** means the check passed, and the next step is attaching the key to a workspace. **Connection failed** means it didn't pass. A key with no organization tag, for example, fails verification.